Finding a slot to meet coworkers, sorting out clashes on a calendar, and setting aside blocks of time for getting work done are three scheduling jobs a user may want handled within Claude. The Claude marketplace listing for Reclaim.ai cites all three as instances of the complex workflows that Reclaim.ai supports, as part of helping users plan, protect and optimize their schedules.